The opening message and the `system` field of a running Claude conversation are part of the history that its thinking blocks depend on. Taking a file or stored memory out of either one counts as an edit and invalidates all earlier thinking. On 2026-12-16 this was observed on the Claude API as a 400 in `"error"` mode, a value of `prefix_mismatch_behavior`. New conversations avoid the problem by delivering untrusted files in a `tool_result` block from the start.